A response from the Claude API may carry a property that is not documented. Java code using the Anthropic Java SDK can still read such a property, even though the SDK is typed around the documented API. The method to call for undocumented response properties is `_additionalProperties()`, with a leading underscore in its name.